A game developer named Tomás has spent a whole weekend in one Claude Code session, sending well over a hundred requests about enemy movement. He wonders when he should have been saving his progress, and how far back he can still go.

No manual saving was needed. Claude Code's checkpointing creates a new checkpoint, a restore point for the files Claude edits, with every prompt he sends that starts a turn. What it tracks are the changes made by Claude's file editing tools.

The reach is limited, though. Claude Code keeps file snapshots for the 100 most recent checkpoints in a session, so the earliest prompts of such a long session fall outside that window. To return to a recent point, Tomás runs `/rewind` and selects the prompt from the list.